**Worked example: refusal fallback through a client handler in C#**

A team uses the Anthropic C# SDK on a platform that is neither the Claude API nor Claude Models on Google Cloud (Anthropic managed). They want declined requests to fall back to `claude-opus-4-8`. Server-side fallback, in either its `"default"` or its array form, is documented only for those two platforms, so the team uses the SDK's beta handler instead.

`BetaRefusalFallbackHandler` lives in the `Anthropic.Helpers` namespace. It is attached to the client through `Handlers`, not to an individual request. The code below shows the shape on `AnthropicClient`; the team sets the same property on their own platform's client.

```csharp
using Anthropic;
using Anthropic.Helpers;

var client = new AnthropicClient
{
    Handlers = [new BetaRefusalFallbackHandler { Fallbacks = [new("claude-opus-4-8")] }]
};
```

The handler's `Fallbacks` accepts the plain `[...]` syntax, unlike the server-side request property, which needs `new([...])`.

Fallback state is kept per conversation. The team creates it with `BetaFallbackState.Create()` and scopes it with a `using` block:

```csharp
var fallbackState = BetaFallbackState.Create();
using (fallbackState.Use())
{
    // requests for this conversation
}
```

Before shipping, the team checks its requests for one exception. If any of them targets `claude-sonnet-5-5` and also sends `between_tools`, the handler is unavailable for that request.